Two kinds of questions reach a pet insurance company's Claude chatbot. One kind is "How do claims work in general?", answered somewhere in a large pile of help content. The other is "What does my policy cover today?", which changes per customer. The developer hopes one mechanism can serve both.

The data decides. Retrieval Augmented Generation (RAG) fetches only the information relevant to the current query. It suits large amounts of static and dynamic context, which would be costly and slow to include in every prompt and can reach context window limits. The help content belongs there.

Queries needing real-time information, such as account balances or policy details, are different: embedding-based RAG is not sufficient for them. Those call for tool use, where Claude signals the application to run a tool with arguments Claude specifies, and the live result informs the reply.